The session's IAM role in Claude Managed Agents on Amazon Bedrock (beta) is the role that a session runs as, and it needs different permissions from the role that signs your requests. Claude Managed Agents also has its own `bedrock:` IAM actions. AWS's guide to Claude Managed Agents lists the permissions for both roles.